**Q: I'm on an older Claude Code build, and every model switch in this session fails with `plugin hooks could not be loaded, so PreModelSwitch hooks could not be checked; see the debug log`. My organization doesn't even manage any plugins. How is that possible?**

That was the behavior before v2.1.260. The message is the earlier wording of the managed-plugin refusal, shown when Claude Code couldn't check the PreModelSwitch hooks that approve or refuse model switches. Those versions retried the plugin load one time and then refused later switches for that session, and they did so even when the organization managed no plugins at all. On a version before v2.1.260, restart the session, which makes Claude Code run the plugin load again.